**When one Claude Code file's model chain replaces another's**

Suppose both `.claude/settings.json` (shared project) and `~/.claude/settings.json` (user) list a chain of fallback models for Claude Code. The result is the project's chain alone, because shared project settings rank above user settings and the two chains are never combined. Order matters in such a chain, so the whole value comes from whichever defining file has the highest precedence. The key that behaves this way is `fallbackModel`, one of four exceptions to list merging.